**Breaking changes in Claude Opus 5.6: the full list**

Claude Opus 5.6 has eight changes that can break code written for Claude Opus 5.5:

1. 30-day data retention is required, except for eligible organizations.
2. Editing earlier turns returns an error by default.
3. Structured outputs gain a new stop reason for rare schema mismatches.
4. Most nonstandard schema keywords return an error.
5. Computer use on Amazon Bedrock requires the toolset.
6. Some MCP server names return an error.
7. Fast mode requests can return an error.
8. Extended batch output isn't available.

The Claude Opus 5.6 migration guide explains how to update code for them.